The GitHub token that a ferry-booking company used for its agent's repository is about to be replaced by the ops team. One Java developer's plan is to throw away the current agent session and start a fresh one with the new secret.

Claude Managed Agents offers a more direct route. A GitHub repository attached to a session is a session resource, and the Anthropic Java SDK can update that resource. The call is `client.beta().sessions().resources().update(...)`, in the SDK's beta namespace, and it takes a new `authorizationToken`:

```java
import com.anthropic.models.beta.sessions.resources.ResourceUpdateParams;

client.beta().sessions().resources().update(repoResourceId, ResourceUpdateParams.builder()
    .sessionId(session.id())
    .authorizationToken("ghp_your_new_github_token")
    .build());
```

Here `session` is the existing session, and `repoResourceId` identifies the mounted repository. The developer obtains that ID from `client.beta().sessions().resources().list(session.id())`.